**Q: Ever since I made my artifact public, Claude Code wants approval before editing it or answering comments. Is that normal?**

Yes, public sharing adds checks. An artifact is a live page Claude Code publishes from your session to claude.ai. After you've shared one publicly, Claude Code asks at least once per conversation before changing it. Comments are handled more strictly: it asks before each reply to a comment on that artifact. These approvals apply outside `bypassPermissions` mode. If the session is in auto mode, the classifier's review takes the place of your approval.